**How to use a model or beta that your Java SDK version doesn't know yet**

A new Claude model or beta header can appear after the release of the Anthropic Java SDK version you have installed. You do not have to wait for a matching constant, because `Model` and `AnthropicBeta` are open classes and not closed Java `enum` types.

**Step 1: build the value from a string.** Both classes have a static factory, `of(String)`, that takes any string:

```java
import com.anthropic.models.beta.AnthropicBeta;
import com.anthropic.models.messages.Model;

Model model = Model.of("some-new-model");
AnthropicBeta beta = AnthropicBeta.of("some-new-beta-2026-01-01");
```

**Step 2: or pass the string straight to the builder.** Many builder methods that expect one of these types also accept a plain `String` and make the `of(...)` call themselves:

```java
import com.anthropic.models.messages.MessageCreateParams;

MessageCreateParams params = MessageCreateParams.builder()
    .model("some-new-model")
    .maxTokens(1024L)
    .addUserMessage("Hello, Claude")
    .build();
```

Writing `.model("some-new-model")` here has the same effect as writing `.model(Model.of("some-new-model"))`.

**Step 3: switch to the constant once it ships.** Strings are chiefly a stopgap for values that are undocumented or not yet supported in your SDK release. When a release includes the value, use the typed constant, in the style of `Model.CLAUDE_OPUS_5`. Constants give you auto-complete and deprecation warnings, which are the reasons to prefer them.

The open design protects responses as well as requests. A plain Java `enum` is not trivially forward compatible, so if the Claude API were updated to return a value the enum lacked, the application could hit a runtime exception. The SDK avoids plain enums for that reason, and the ability to construct values from arbitrary strings follows from the classes being open.